An internal naming habit at a museum software vendor prefixed custom tools with a project code, which produced `ant__lookup_artifact` for the antiquities catalog. The developer now tries to let the agent process a whole collection in parallel, and the agent won't accept the update.

In Claude Managed Agents (beta), an agent with a custom tool named `ant__...` accepts only an update that sends `tools` with no `ant__` name. A request carrying just the `multiagent` change does not qualify.

The fix is one `agents.update()` that does both things. It turns on dynamic workflows, which let the agent write a workflow and run it across many threads, and it sends `tools` with the offending tool removed or renamed, for example to `lookup_artifact`. Until then, new sessions for that agent are refused with a 400, while existing sessions go on.